# From edit to npm: the stages of a change to the Anthropic SDK for TypeScript

This timeline follows one code change through the anthropics/anthropic-sdk-typescript repository, which produces the npm package `@anthropic-ai/sdk`. The order shown is one natural way to work through the repository's contributing rules.

**The edit.** The contributor changes a file, knowing that most of the SDK is generated code. Hand-made modifications persist from one generation to the next, yet they may cause merge conflicts between manual patches and the generator's own changes.

**The tidy-up.** Formatting in this repository is handled by prettier and eslint. Running `pnpm lint` lints the code, while `pnpm fix` formats it and automatically fixes all lint issues.

**The tests.** Most tests depend on a mock server set up against the OpenAPI spec, and the project points to steady (github.com/dgellow/steady) for it. The server starts first and the tests follow:

```sh
$ ./scripts/mock
```

```sh
$ pnpm run test
```

**The contribution.** Submitting the work carries a legal effect. Anyone who contributes to the repository agrees that the contribution is licensed under the Apache License, Version 2.0.

**The release.** When changes are made via the automated release PR pipeline, they should publish to npm automatically. Changes that were not made through that pipeline may call for a manual release instead.